Walking a customer through linking over a support call is easier with the sequence in mind. First comes the choice of Claude organization, which people with a single Claude Platform organization won't see. An explanation of billing follows, then the monthly spend limit, which can be entered or skipped. The customer finally reviews the app's abilities and the cap before clicking **Link and authorize**. Throughout, the app's name stays visible and **Cancel** is available. These screens make up the Linked billing approval page at `auth.claude.com`, part of a Claude API beta.